Someone who was reactivated in the directory can still show as deactivated in Claude for Government, because the account comes back only when there is a free seat for it. Freeing a seat and then deactivating and reactivating the person in the directory resolves this. The seat was given up earlier: unless provisioning refuses, a linked account is deactivated and its seat released by a directory deactivation.